**Rejoining an engagement keeps failing in my Zoom Contact Center integration. A teammate thinks it's the lifecycle callbacks or our deep-link setup. Is that a sensible place to start?**

Your teammate named the right suspects. The fast decision tree in the Contact Center Web preflight runbook, which ships with the partner-built Zoom plugin in Anthropic's knowledge-work-plugins repository, maps a failed rejoin or resume to a mismatch in lifecycle callbacks or in the deep-link/scheme configuration. Check both. If the integration is on iOS, the same runbook also says, in its cleanup and upgrade step, to forward app lifecycle callbacks.